**Claude Fable 5 to Claude Fable 5.1: do prompts need another look?**

*It's just a point release, so I figured my Claude Fable 5 prompts carry over to Fable 5.1 with nothing to check. Right?*

There is more to check than the version number suggests. Anthropic's guide "Prompting Claude Fable 5.1" lists eight areas of difference from Claude Fable 5:

- effort levels
- finishing long tasks
- user-facing progress updates
- passing thinking blocks back unchanged
- tool-call batching in agent loops
- search triggering at low effort
- formatting
- writing density

For an agent loop, the items on thinking blocks and tool-call batching are directly relevant. The same guide applies to Claude Mythos 5.1.